**Owner access**, **Can view**, and **Can manage** are all names from the **Admin permissions** tab of a custom role in claude.ai, but they sit at different levels. **Owner access** is a row of its own. **Can view** and **Can manage** are settings inside another row, **Security posture**, which can give the role access to the Security posture page. Organizations on a HIPAA-ready Enterprise plan do not have the **Security posture** row.